**Guarding against unintended command execution through file writes**

Writing to certain shell and git locations can cause commands to run that nobody intended, so Claude Code asks the user first. This prompt was added in release 2.1.160 (June 2, 2026). The locations it covers are `~/.config/git/` and three shell startup files: `.bash_login`, `.zlogin` and `.zshenv`.